The Anthropic Python SDK pattern for adaptive thinking, where Claude sizes its own reasoning per request, has three steps. Create the client with `anthropic.Anthropic()`, call `client.messages.create` with `thinking` set to the adaptive type, and loop over `response.content`, printing `block.text` only when `block.type` is `"text"`.

```python
import anthropic

client = anthropic.Anthropic()

prompt = "A job adds one month to the current date and sometimes fails. Why?"

response = client.messages.create(
    model="claude-opus-5-6",
    max_tokens=16000,
    thinking={"type": "adaptive"},
    messages=[{"role": "user", "content": prompt}],
)

for block in response.content:
    if block.type == "text":
        print(block.text)
```